**A command is cut off with no chance to clean up**

Midway through writing a file, a shell command is terminated, and so are the background processes that it launched. It never gets to release its lock or finish the file. In a cloud environment, two events lead here: the agent ended the script that was running the command, or the server ended that script at the memory limit for the thread's open scripts. Both are part of how async tools (beta) work in Claude Managed Agents.